**What to save before leaving claude.ai**

Felix, an event planner, learns that his agency moves from Claude Enterprise to Claude Desktop on 3P (the desktop app on the agency's cloud provider) next Monday. He assumes everything will copy over. The import brings his chats and projects, but several things need saving first, in claude.ai:

- Download the Word, Excel, PowerPoint, and PDF files Claude created, and export artifacts he needs in another format.
- Gather the original files he uploaded to projects and chats, because they don't come over.
- Copy his memory and his Instructions for Claude (called Instructions in the newer Settings layout) into a local file.
- Download the skills he built from Customize > Skills.
- Note the connectors he uses, so he can ask for any that are missing.